**Q: I'm about to create the load balancer for our Claude apps gateway on Google Cloud. Is there anything to sort out about its address first?**

Yes. Reserve an internal IP address first, and then create the front end with that address. This applies to both kinds of front end in the Google Cloud example for Claude apps gateway: an internal Application Load Balancer in front of Cloud Run, and an internal GKE Ingress of class `gce-internal`.

You will use the address again in `gateway.yaml`. The `listen.trusted_proxies` field, which names the proxies whose `X-Forwarded-For` header the gateway accepts, includes the front end's own IP address whenever that front end is a load balancer or an Ingress, along with its source ranges.